**Getting an updated handbook to Claude**

When a company revises its employee handbook, an app that refers to the stored PDF by its old ID keeps sending Claude the old text. Changing the stored copy in place is not an option. The app has to upload the revised PDF as a separate file, save the different file ID that comes back, and use it in later Claude API requests. This follows from a rule of the Files API, where the handbook is stored: an uploaded file can't be edited.